An astronomy club's volunteer wants a small Python script that prints a readable explanation for the monthly newsletter, without stray non-text content and with some sign of whether the answer was cut off. This Messages API call to Claude Sonnet 5.6 does that:

```python
client = anthropic.Anthropic()

response = client.messages.create(
    model="claude-sonnet-5-6",
    max_tokens=4096,
    messages=[
        {"role": "user", "content": "Compare refractor and reflector telescopes"}
    ],
    output_config={"effort": "medium"},
)

print(f"Stop reason: {response.stop_reason}")
for block in response.content:
    if block.type == "text":
        print(block.text)
```

No `thinking` field appears, which is valid: Claude Sonnet 5.6 runs with adaptive thinking, deciding for itself when and how much to reason, and effort controls the amount. The loop tests `block.type` because a `thinking` block can come first. Printing `response.stop_reason` shows whether the reply hit `max_tokens`, a limit that thinking counts toward.